**How far the Claude Platform SDKs reach into operations work**

Developers usually meet a Claude Platform SDK when they send their first message to the Claude API. Operations work raises a further question: which administrative and monitoring tasks can stay in SDK code, and which cannot?

Organization management can stay there. Members, invites and keys are the territory of the Admin API, and both an SDK and the CLI can drive it. A team that already writes against an SDK can script invitations or key management without switching tools.

Tracing has an SDK form too. OpenTelemetry SDK tracing begins with an install command that differs by language, followed by tracer provider setup. It is configured with SDK options and with environment variables, and the specifics are at `https://platform.claude.com/docs/en/manage-claude/opentelemetry/sdk.md`. SDK tracing is not the only form, because Claude Platform also offers API tracing. Before choosing, compare what each one covers in the overview at `https://platform.claude.com/docs/en/manage-claude/opentelemetry.md`. That overview includes example traces, content modes and limits, and the rules for token counting.

One task falls outside the SDKs. The legacy Usage & Cost Reports, served by the `usage_report` and `cost_report` endpoints, are curl-only, and no Claude Platform SDK includes them. A nightly job that manages members through an SDK and then pulls a legacy cost report therefore has two parts: SDK calls for the members and a curl call for the report.